**Q: What stops two MCP add-ons that cover the same area from working in totally incompatible ways?**

In the design of SEP-2133 (created 2025-01-21), the safeguard is the extension repository. Model Context Protocol extensions, which are optional capabilities added on top of the core protocol, are organized into repositories with their own maintainers. The SEP names the failure case that this grouping avoids: different extensions in one area behaving incompatibly with each other. Repositories bring a second benefit, since much of the governance work can be delegated to the repository maintainers.

Because SEP-2133 has reached Final status, its text does not reflect later protocol changes. The current MCP specification is the authoritative place for requirements.